A community forum has flagged spam for a long time with a small background worker that nobody touches. In March 2026, a volunteer developer notices that it calls `claude-3-haiku-20240307` and wonders how long it can be left alone.

That ID is Claude Haiku 3, and it had a deadline. Anthropic announced the model's deprecation on February 19, 2026, which set a date for taking it out of service: retirement was scheduled for April 20, 2026. The recommended migration target is Claude Haiku 4.5. The volunteer's task is to move the worker to Claude Haiku 4.5 and check its spam decisions before that date. The retirement took place on April 20, 2026 as scheduled, and all requests to Claude Haiku 3 have returned an error since then.